**Uploading a Skill to a workspace**

Uploading a Skill on the Claude Platform is a one-time step. The Skill, a folder of instructions, scripts, and resources centered on `SKILL.md`, goes into a workspace, and later requests refer to it by its ID. There are two ways to upload: directly on the Claude Platform, or programmatically. In the Anthropic Python SDK, the programmatic route is `client.skills.create`, which returns an object whose `id` is the value to reference.